Claude's workplace memory keeps growing after first-run setup, organically and through natural conversation. During setup itself, an unavailable data source is to be skipped and the gap noted. How people are actually referred to should always be captured, since nicknames are considered critical. All three points are among the notes in the `start` skill of Anthropic's productivity plugin, found in the anthropics/knowledge-work-plugins GitHub repository.